**Q: Goal: agents on our self-hosted Claude Managed Agents install should reach our package mirror and nothing else. Where do I enforce that?**

Enforce it on the sandbox. Workers, the programs that run an agent's shell and file tools, have the network access of the container, VM, or other sandbox that hosts them, and every command an agent runs through a worker has the same access. Limit that sandbox to the mirror's host, and the agent's commands are limited with it. The server's own list of destinations doesn't restrict workers.

If you also run the optional egress gateway, count it as a separate source of traffic. It makes its own connections to the hosts that you list for it, and it sends those hosts the credential values that you stored for them.